**Anthropic set up our Claude Enterprise organization and emailed me the Primary Owner invite about a month ago. I never got to it. Surely that first one doesn't expire?**

It does. When Anthropic provides a new Claude Enterprise organization and invites the Primary Owner, that initial invitation has the same 21-day expiration as the invitations sent to regular members. After about a month, yours is past that window.

Your next step is to reach out to your account manager, who is the contact for an expired initial invitation. Once you're in and inviting colleagues, keep the same 21-day limit in mind for them: people who don't accept in time need to be re-invited.